One slow tool call can be answered more than once on the Messages API when the model supports async tools, as Claude Opus 4.8 and newer models do. Position in the conversation names each answer. The `tool_result` block in the `user` message directly following Claude's call is known as the first result. Every further block for that call, however many messages afterward, is known as a late result. Neither name says whether the call has ended, which depends on the block's `status`.